**Session trace: following four tool calls under `auto` in Claude Managed Agents**

This illustrative trace shows a client's view of one session in which the agent toolset and a custom tool use the `auto` permission policy. With `auto`, the server examines each call's input together with the session's content so far, and assigns one outcome of three: run, deny or pause. The outcomes below belong to this run only, since the same tool can be treated differently on another call.

**Call 1, `read`.** The server determines that the call is safe. It executes just as an `always_allow` call would, and the client is asked nothing.

**Call 2, a custom tool.** This call is also judged safe, but the application executes custom tools. The `agent.custom_tool_use` event reaches the client marked `allow`; the application runs the tool and returns a `user.custom_tool_result` event.

**Call 3, `write`.** The server reaches no determination and the call pauses. From the client's side this is identical to an `always_ask` pause. A reviewer approves, quoting the ID of the triggering event:

```json
{ "type": "user.tool_confirmation", "tool_use_id": "sevt_abc123", "result": "allow" }
```

**Call 4, `read` again.** The agent now wants `.env`, and this time the call pauses, although call 1 used the same tool without stopping. The reviewer declines and suggests an alternative:

```json
{ "type": "user.tool_confirmation", "tool_use_id": "sevt_def456", "result": "deny", "deny_message": "Read .env.example instead" }
```

`deny_message` is optional. When present, it is handed to the agent as the result of the rejected call, which lets the agent change course. In both confirmations `tool_use_id` is the event's `sevt_...` ID, not a `toolu_` ID.